The **tres-data-collection-commit** skill in the TRES Finance plugin for Claude Code sets a format for showing wallets when a user wants on-chain data collected for only some of them. Wallets fetched from Tres Finance appear as a numbered plain-text list giving each one's name, short address and platform. If there are more than about 25 wallets, the skill shows the first 25 and tells the user that they can reply with wallet names, addresses or IDs to narrow down.